Wanjiru hands Claude Code a long task, switches to code review, and returns half an hour later to find that it has been waiting on a question for most of that time. Her workaround is a kitchen timer that reminds her to check.

Hooks in Claude Code handle this properly. A hook is a shell script that fires on an event, such as before a tool runs, after a file edit, or when Claude is waiting on the user. What Wanjiru needs is a common first choice: a Notification hook that pings her desktop when Claude needs input.

The same mechanism covers other chores. A hook can run her linter after every edit, post to Slack, or block edits to protected paths.